To see which members an organization-owned Plugin is for, read its installation settings through the Claude API. Sending `GET` to the path below returns them as a list, and the setting that was created most recently appears at the top.

```
GET /v1/organizations/plugins/{plugin_id}/installation_settings
```

The `{plugin_id}` segment names the Plugin whose settings are listed. This endpoint is called List Plugin Installation Settings.